In Claude Code, Opus 4.6 and Sonnet 4.6 can be moved off adaptive reasoning and onto the fixed thinking budget that `MAX_THINKING_TOKENS` controls. Fable models, Haiku 5.5, Sonnet 5 and later, and Opus 4.7 and later cannot, since adaptive reasoning is always in use on them. For the two 4.6 models, the change is made by setting `CLAUDE_CODE_DISABLE_ADAPTIVE_THINKING` to `1`; on the other models named here the variable has no effect.

```json
{
  "env": {
    "CLAUDE_CODE_DISABLE_ADAPTIVE_THINKING": "1"
  }
}
```